After a long weekend, Raj finds that his pull request bot has gone quiet. His hand-written client registered its callback with the GitHub MCP server once and never contacted it again. The GitHub example in SEP-3415, the MCP Events extension (created 2026-10-05), explains the silence: a webhook subscription there is stored under a TTL (time to live), and without a refresh the stored key expires and the subscription is gone.

Keeping it alive takes no special method. The client calls `events/subscribe` again with the same key, the server refreshes the TTL, and the response returns a new `refreshBefore` along with `cursor` and `deliveryStatus`. Raj's client needs to repeat that call before each `refreshBefore`. In the example the server stores the subscription in Redis and extends it with `EXPIRE`, though Redis is only illustrative.